`heart` and `dizzy` are two states of the claude-desktop-buddy desk pet, Anthropic's example ESP32 device that lets a user approve or deny Claude's permission prompts from the hardware itself. The pet enters `heart`, shown as floating hearts, when an approval is given in under 5 seconds. It enters `dizzy`, shown as spiral eyes and wobbling, when the user shakes the stick, meaning the M5StickC Plus board that runs the firmware.